# Decision guide: which Claude Desktop key controls scheduled tasks, keep awake and the built-in browser?

Administrators control these features through managed configuration. Each setting has an MDM key for plist or registry deployment and a JSON path for local-file or bootstrap configuration.

**Should users have scheduled tasks?** Use the boolean `scheduledTasksEnabled` (`workspace.scheduledTasksEnabled`), added in v2.110.0 (2026-09-15).

**What lifetime should a scheduled task's tool approval have?** That is a separate key, the integer `mcpScheduledTaskApprovalLifetimeDays` (`mcp.scheduledTaskApprovalLifetimeDays`), which arrived in v2.7032.0 (2026-09-22).

**Is keep awake allowed?** The same v2.7032.0 release added the boolean `keepAwakeEnabled` (`workspace.keepAwakeEnabled`).

**Is the built-in browser allowed, and for which sites?** Release v2.2553.0 (2026-09-17) added four keys:

- `builtinBrowserEnabled` is a boolean that allows the browser.
- `builtinBrowserDefaultDomainPolicy` sets the default site policy to `allow` or `block`.
- `builtinBrowserAllowedDomains` is a string array of allowed sites.
- `builtinBrowserBlockedDomains` is a string array of blocked sites.

This JSON allows scheduled tasks with a seven-day approval lifetime, disallows keep awake, and allows the browser with a `block` default and one allowed site:

```json
{
  "mcp": {
    "scheduledTaskApprovalLifetimeDays": 7
  },
  "workspace": {
    "scheduledTasksEnabled": true,
    "keepAwakeEnabled": false
  },
  "builtinBrowser": {
    "enabled": true,
    "defaultDomainPolicy": "block",
    "allowedDomains": ["docs.example.com"]
  }
}
```

The list of blocked sites goes in `builtinBrowser.blockedDomains`. The keys in this example first shipped in three different releases, and v2.7032.0 is the latest of them.